**One name, three places: `workspace_id` in Anthropic's Terraform provider**

On the Claude API, `workspace_id` turns up in several parts of a Terraform setup, and its job depends on where it sits.

**On a federation rule.** A Workload Identity Federation rule lets a workload, such as a CI run, exchange its identity token for a short-lived access token. There, `workspace_id` ties the rule to a workspace. It is the preferred setting. The alternative, `applies_to_all_workspaces`, is meant only for a rule that has to cover every workspace in the organization.

```hcl
workspace_id = anthropic_workspace.research.id
```

**In the provider block of a workspace configuration.** Here the argument normally works as a guard: if the credential acts in some other workspace, the provider stops. One kind of credential changes its meaning. With a personal or service account key that is scoped to the organization, the argument selects the workspace, a choice otherwise made by the credential.

The guard matters when Terraform built the workspace itself. The provider authenticates before it plans, and the credential fixes the workspace, so a single `terraform apply` cannot create a workspace and also manage Managed Agents resources in it. A first configuration creates the workspace and a federation rule for it. A second one runs with a credential for that workspace, and its provider block is where `workspace_id` belongs.

**In the aliased organization-level block.** Here the argument is not allowed. The block that serves organization resources names an organization-level profile in `profile` and cannot set `workspace_id`:

```hcl
provider "anthropic" {
  alias           = "admin"
  organization_id = var.organization_id
  profile         = "admin"
}
```

The `admin` profile comes from `ant auth login --profile admin --scope org:admin`.